**Extracting the `text` content block**

A `text` block is the content block in a Claude API response that holds reply text. Anthropic's Python customer support chatbot searches the response content for the first block of that type with `next`, using `None` as the default. If no such block exists, it raises an "Unexpected response type" exception.

```python
text_block = next(
    (block for block in response_message.content if block.type == "text"), None
)
if text_block is not None:
    response_text = text_block.text
    self.session_state.messages.append(
        {"role": "assistant", "content": response_text}
    )
    return response_text

raise Exception("An error occurred: Unexpected response type")
```